A 400 on a grouped or filtered connector usage request can come from its sort parameters. On the Claude API's Get Connector Usage endpoint, used by Claude Enterprise organizations with a `read:analytics` key, a request that has `group_by[]`, or that filters on `user_id`, `rbac_group_id` or `product`, is rejected in two cases: it sends `order` with no `order_by`, or it explicitly sends `order_by=connector_name`. The first case looks like this:

```
GET /v1/organizations/analytics/connectors?date=2026-06-10&filter[]=product:chat&order=desc
```